Every endpoint of the Spend Limits API for Claude Enterprise requires an Enterprise Admin API key, and the scope needed depends on the HTTP method. `GET` endpoints need `read:spend_limits`. `POST` and `DELETE` endpoints need `write:spend_limits`. The key is created in claude.ai by the organization's primary owner, who also selects which scopes it carries.